Digital menu boards in a fast-food franchise are updated through Claude. The developer invented two conventions: the string "done" when a screen refresh returns nothing, and the prefix "FAIL:" when a screen is offline.

The Claude API's `tool_result` block, which answers a tool call, covers both cases. Its `type` is `tool_result`, and `tool_use_id` carries the `id` of the `tool_use` block being answered. `content` and `is_error` are optional. A block with just the first two fields is a valid empty result, and `is_error: true` marks a tool that failed or a call that was invalid:

```json
{
  "role": "user",
  "content": [
    { "type": "tool_result", "tool_use_id": "toolu_01" },
    {
      "type": "tool_result",
      "tool_use_id": "toolu_02",
      "content": "Screen 4 is offline",
      "is_error": true
    }
  ]
}
```